Priya keeps the software inventory for a small game studio. A teammate reported odd behavior in a coding session in mid-September 2026, and she wants to record which command-line coding tool the desktop app was carrying at the time. The teammate's ticket gives only the app version, v1.52386.6.

That number is enough to answer her question. Claude Desktop bundles the Claude Code CLI, and Claude Desktop v1.52386.6, released on 2026-09-13, updated the bundled Claude Code CLI to version 2.1.270. The same release listed no user-facing changes for Cowork or for third-party (3P) deployments. Priya can write 2.1.270 in the ticket. She shouldn't assume that the number holds for other app versions: Claude Desktop v20.24353.0 (2027-01-05), for example, bundled Claude Code 2.1.359.